**Q: Our logs record only `stop_reason`, and it reads "stop_sequence" without saying which of my markers matched. Where's that info?**

It sits in a second field of the Claude Messages API response. The value `stop_reason: "stop_sequence"` tells you that Claude emitted one of the custom strings you passed in `stop_sequences`. The separate `stop_sequence` field identifies the one that fired, so log both. Mind the naming: the request parameter is plural, and the response field is singular. Here is a Python SDK example:

```python
import anthropic

client = anthropic.Anthropic()
response = client.messages.create(
    model="claude-opus-5-6",
    max_tokens=1024,
    stop_sequences=["END", "STOP"],
    messages=[{"role": "user", "content": "Generate text until you say END"}],
)

if response.stop_reason == "stop_sequence":
    print(response.stop_reason, response.stop_sequence)
```